Checking refund eligibility, cancelling a paid Claude plan and getting the refund all happen in one support conversation, provided the Terms of Service class the payment as refundable. After logging in, the subscriber clicks their name or initials at the lower left, picks "Help" and "Get help," and opens the messenger on the window's right side. Clicking "Send us a message" and "Accept" brings up the available options, and the one to choose is "Claude Refund Request." It asks for a refund reason and prompts through an eligibility check; eligible subscribers stay in the messenger to finish the cancellation and refund.